**Q: Tools are defined, Claude LLM is ready. How do I build the LlamaIndex agent, ask it something, and get just the answer text?**

Create it with `ReActAgent.from_tools`, query it with `chat`, and read `response.response`. This Python follows the Claude Cookbook's LlamaIndex ReAct agent tutorial (March 2024), where `multiply_tool` and `add_tool` are functions wrapped with `FunctionTool.from_defaults` and `llm` is `Anthropic(model="claude-opus-5-5")`:

```python
from llama_index.core.agent import ReActAgent

agent = ReActAgent.from_tools([multiply_tool, add_tool], llm=llm, verbose=True)
response = agent.chat("What is 20+(2*4)? Calculate step by step ")
print(response.response)
```

The first argument is the list of tools. The object that `agent.chat` returns holds the final answer text in its `response` attribute, which the tutorial displays as HTML in the notebook.